Claude Code, Anthropic's command line tool for agentic coding, proposes targeted fixes once it has identified an issue. The October 2025 article "Fix software bugs faster with Claude" says these fixes match the developer's coding style and project conventions and follow existing patterns and architectural decisions. It describes every edit as local, permissioned and reversible. By default, Claude Code requests permission before modifying files.